**Q: Total beginner question: do I have to do something to activate thinking on Claude Fable 5.2, or choose between modes?**

There's nothing to activate and nothing to choose. Claude Fable 5.2 (`claude-fable-5-2`) has a single thinking mode, called adaptive thinking, in which the model itself decides how much to think. That mode is always on. The reverse also holds: no setting lets a developer switch it off. You may read about extended thinking, the manual mode that uses `budget_tokens`, but that belongs to earlier models. What you can adjust on Claude Fable 5.2 is how deeply it thinks, and the effort parameter is the control for that.